The engineers behind a bike-share app have an agent that deploys branches to staging. Their client blocks until each deploy ends, so a request for the release note sits unsent.

Async tools in Claude Managed Agents (beta, header `managed-agents-2026-04-01`) fit this. The custom tool's definition stays unchanged, and the session is created with async tools turned on. The client starts the tool in the background when `agent.custom_tool_use` arrives, sends a `user.message` meanwhile, and sends `user.custom_tool_result` once the result is ready. In Python:

```python
def deploy(call_id, tool_input):
    try:
        text, is_error = run_deploy(tool_input), False  # Your own code
    except Exception as error:
        text, is_error = f"Deploy failed: {error}", True
    client.beta.sessions.events.send(
        session_id,
        events=[{
            "type": "user.custom_tool_result",
            "custom_tool_use_id": call_id,
            "content": [{"type": "text", "text": text}],
            "is_error": is_error,
        }],
    )

# In the event loop
if event.type == "agent.custom_tool_use" and event.name == "deploy":
    threading.Thread(target=deploy, args=(event.id, event.input)).start()
    client.beta.sessions.events.send(
        session_id,
        events=[{"type": "user.message", "content": [
            {"type": "text", "text": "While that runs, draft the release note."}
        ]}],
    )
```

This code skips permission checks, so it suits only tools on `always_allow`.